Someone is selling mugs online printed with a small publisher's cover art. The publisher's lawyer wants the sales stopped and wants to learn how much was already sold.

The cease-and-desist skeleton in `/demand-draft`, a skill in the litigation-legal plugin of Anthropic's claude-for-legal repository, gives this letter seven parts. It applies only when the team has provided no seed doc, meaning its own example letter.

The draft first names the parties and identifies the right asserted: trademark, copyright, contract or common law. It then sets out the infringement as specific acts with dates and evidence. The demand tells the recipient to cease immediately, remove, account for past use, and confirm compliance in writing. After that come a compliance deadline and the consequences of non-compliance: litigation, injunctive relief, statutory damages if applicable, and fees. A preservation demand covers documents, metadata and systems related to the alleged conduct, and a signature block closes the letter.